An open-source maintainer has ten minutes to judge a suggested fix. He wants three things quickly: what was wrong, which tests were run, and which files were looked at. The Claude Security plugin for Claude Code records all three for every patch it writes.

In `patches.json`, the fix job's working record, a unit with status `patch_written` carries `summary`, `tests_run` and `reviewed_paths`. The `summary` is one line giving the root cause and what the change does. `tests_run` holds the verifier's test commands verbatim, or "none possible: …" when there were none to run. `reviewed_paths` is the verifier's `REVIEWED_PATHS` list in name-status form.

```json
"summary": "The export endpoint interpolated the user-supplied table name into SQL; the patch binds it against the allowlist of exportable tables instead.",
"tests_run": "python -m pytest tests/ -q (41 passed)",
"reviewed_paths": ["M src/export.py"]
```